**What a Skill Is: A Textbook Passage**

Anthropic's "Complete Guide to Building Skills for Claude" defines a skill as a set of instructions that teaches Claude how to handle specific tasks or workflows. The instructions are packaged as a simple folder.

The guide calls skills one of the most powerful ways to customize Claude for a person's specific needs, and its reasoning concerns repetition. Without a skill, a user re-explains the same preferences, processes and domain expertise in every conversation. Skills, in the guide's words, "let you teach Claude once and benefit every time."

Repeatable workflows are where the guide says skills are powerful, and it offers four examples:

- generating frontend designs from specs
- conducting research with consistent methodology
- creating documents that follow a team's style guide
- orchestrating multi-step processes

In the third example, a team that wants its documents to follow a style guide would otherwise describe that style guide to Claude in each new conversation. A skill holds those instructions in its folder so that the explanation is given once.

The guide also says that skills work well with Claude's built-in capabilities, and it names code execution and document creation as examples of such capabilities.